**I'm new to Claude Tag in Slack. When I message Claude privately, just the two of us, what can it get into? And whose name ends up on what it does?**

A one-to-one DM uses the same engine as a channel, but it runs on your own claude.ai account. Claude reaches whatever your own claude.ai connectors are connected to, not what an admin granted to a channel. The work is attributed to you, with one exception: pull requests are authored by the Claude GitHub App, even when you ask for them from a DM. That setup makes a one-to-one DM the best place for personal tasks that use your own data.